Sixty seconds is the shortest life a federated Anthropic access token can have. In Workload Identity Federation for the Claude API, exchanging an identity provider JWT that has 20 seconds left produces a 60-second token, even though twice the remaining time is only 40. Above that floor, the lifetime is whichever is lower: two times the JWT's remaining lifetime, which keeps the token from long outliving the identity behind it, or the limit on the federation rule. That limit is `token_lifetime_seconds`, 3,600 seconds by default.